An archivist at a town library has Zoom record its public talks to the cloud. She wants her system to learn when each recording is ready and then pull the files into the library's collection, and her volunteer developer needs to know which part of the Zoom plugin covers each step.

In the cloud recording path of the Zoom plugin's Meeting SDK bot guide, two skills share the work. The `zoom-webhooks` skill covers receiving the `recording.completed` event, which the integration subscribes to. The `zoom-rest-api` skill covers downloading the assets through the recordings APIs, using either of two endpoints:

```
GET /meetings/{meetingId}/recordings
GET /users/{userId}/recordings
```

The first path is keyed by a meeting ID and the second by a user ID. On this path the Meeting SDK is used only for the bot that joins the meeting.